**Running MCP tunnel setup on Docker Compose (Claude Enterprise)**

*First time replacing the CA that setup made on our Compose host. I've deleted the old CA files and have a setup token. How do I run setup, and how will I know it worked?*

Go to the deployment directory on the first host, run this, and paste the setup token when prompted:

```bash
(
  printf 'Setup token: '; read -rs API_TOKEN; echo
  export API_TOKEN
  docker compose run --rm -T -e API_TOKEN setup </dev/null
)
```

The token reaches the `setup` service as the `API_TOKEN` environment variable. Setup writes its certificate authority (CA) and the proxy's server certificate into `data/`, though it keeps a CA that it finds there already. A successful run's log finishes with `init completed successfully`.